**Which settings really apply to this organization?**

Lists of users, roles, and groups answer questions about structure. A question about the data-privacy, security, or capability configuration that applies to one organization goes to a different call in the Claude Compliance API. That call returns what is actually in force, one organization at a time, and it is meant to be used alongside the directory listings. It is the effective-settings endpoint.